AWS CloudFormation calls, Google Cloud batch requests, and form bodies sent to Google APIs are examples of indirect calls that fail once any block type is listed in `SELF_HOSTED_AGENT_PROXY_BLOCK_DANGEROUS_CLOUD_CALLS` on Claude Code's self-hosted Agent Proxy. Direct examples map as follows. S3 copies and batch deletes, plus some Cloud Storage copies, fall under `storage`. EC2, EBS, and Compute Engine writes or serial console and screenshot reads fall under `compute`. STS, IAM, some token-returning AWS calls, Google API keys, `setIamPolicy`, Cloud Build, and GKE fall under `credentials`. Secrets Manager, the Systems Manager API, KMS, Secret Manager, Parameter Manager, and Cloud KMS fall under `secrets`.